**Uploads from an excluded member skip the file check**

An architecture firm screens uploads to Claude with its own AI security server and caps how large they can be. One afternoon the IT engineer notices that a senior designer uploaded a drawing set above the cap, and the server logs show no trace of it.

The firm's Claude Enterprise organization uses Inference hooks, which send chosen content to that server for an allow or deny verdict, with **Check files** (beta) turned on. The designer is set to **Custom roles** and holds a role excluded under **Who is inspected**. That explains both symptoms. With **Check files** on, a member left out of inspection also has no file check, and the organization's file size limit doesn't apply to that member.

To have the designer's uploads checked and capped, the engineer must end the exclusion, either by removing the role from the exclusion list or by unassigning it.